**How does my loop know the stream is over, and where do errors go?**

*Rust beginner. With a Claude API stream, do I need to watch for some "done" flag and check for failures separately?*

Neither needs extra code. In the Claude API Rust SDK, bind the stream with `let mut stream`, then call `stream.try_next().await?`, which gives `Some(event)` for every event:

```rust
let mut stream = client.messages().create_stream(params).accumulate().await?;
while let Some(event) = stream.try_next().await? {
    // handle event
}
```

The `while let Some(event)` pattern keeps going as long as events arrive and exits when the stream ends. Failures take the other path: the `?` passes an error up to the calling function. An API error in the middle of the stream is `anthropic::StreamError::Event`, and the SDK does not retry a stream that has started.